**Deciding who is allowed to send invitations**

Two sisters each administer Claude at work. Nadia's bakery chain has a new Team organization, where she was surprised that shop managers could invite coworkers on their own. Farah's insurance employer is on Enterprise, where colleagues complain that they can't invite anyone.

They are seeing the two defaults for member-to-member invites, the feature that lets non-admin members invite teammates by email. On Claude Team plans, it's enabled by default for new organizations. On Claude Enterprise plans, it's disabled by default.

Either default can be changed, because admins can enable or disable member-to-member invites from the admin settings. If Nadia turns the feature off, only admins can send invitations at the bakery chain. If Farah turns it on, her colleagues can invite teammates whose email matches one of the organization's allowed domains.